The deal posture questions (2M-a) open the M&A module of the cold-start-interview skill in Anthropic's claude-for-legal corporate-legal plugin. The first asks whether the company is buy-side, sell-side or both. The answer only sets the house default, since the skill notes that most companies have experienced both over time; the actual side of any live deal is captured by the per-deal `--new-deal` flag. Two more questions follow: whether the company is a serial acquirer with a standard playbook or designs each deal from scratch, and who runs deals, whether corp dev, legal, outside counsel as lead, or a mix.